**The sample response for Claude's chat project analytics shows `user_id` and `rbac_group_id` on the row, but mine don't have them. Am I missing a permission?**

Those fields depend on grouping. In Get Chat Project Usage (`GET /v1/organizations/analytics/apps/chat/projects`, beta), `user_id` is present only when you send `group_by[]=user_id`, and `rbac_group_id` is present only with `group_by[]=rbac_group_id`, which breaks projects out per RBAC (role-based access control) group.

`rbac_group_name` accompanies the group ID when name resolution is available. It is null if the group was deleted or its name could not be resolved, so key your data on `rbac_group_id`. A user counts toward every group they held during each covered UTC day, so grouped rows can sum above organization totals. The access requirements are a Claude Enterprise plan and a key with the `read:analytics` scope.